**Can someone walk me through real numbers? I reuse a 200k-token manual in many Claude Fable 5.1 requests and want to see what caching does to the bill.**

Prompt caching charges one rate to store content (a cache write) and another to reuse it (a cache read). On Claude Fable 5.1, for 200k tokens:

- Ordinary input at $10 / MTok (million tokens): $2.00
- 5-minute cache write at $12.50 / MTok: $2.50
- 1-hour cache write at $20 / MTok: $4.00
- Cache read at $0.25 / MTok: $0.05

Either write costs more than sending the manual uncached, and the 1-hour write costs double the base input price. The savings arrive with the reads, at five cents each. These rates belong to Claude Fable 5.1, and cache read pricing differs by model.